# Questions and answers: moving from text chat to voice mode in Claude

Voice mode is a beta feature of the Claude apps, on every plan, for speaking to Claude and hearing its replies. People used to typing often ask the following.

**Do I have to commit to either typing or talking for a whole conversation?**
No. One conversation can hold both, and you can change between text and voice seamlessly. The earlier context carries over, so you can type a URL or a piece of code partway through and then go back to speaking.

**Which model answers when I turn voice mode on?**
The one you most recently used in text chat, such as Sonnet, Opus, or Haiku. Voice mode moves you to the latest generation of that model automatically. Claude Fable is an exception, since it isn't currently available in voice mode.

**Can I speak more than one language with Claude?**
Yes. Voice mode lets you talk with Claude in many languages.

**Do I lose web search or my connected tools when I start talking?**
Both remain usable. Claude can search the web during a voice conversation and can use tools you have connected, including Gmail, Google Calendar, Google Docs, and Slack.

**Is voice usage tracked apart from my normal limits?**
It is not. Your voice conversations count toward the regular usage limits of your subscription plan.